**Four checks on an access token, one PyJWT call**

An access token reaching a Python Model Context Protocol (MCP) server needs a valid signature, the expected issuer, the right audience, and a current lifetime. The call below accepts only RS256, expects the server's own URL as audience, allows a `leeway` of 30, and requires an `exp` claim.

```python
claims = jwt.decode(
    token,
    signing_key,
    algorithms=["RS256"],
    issuer="https://auth.example.com",
    audience="http://localhost:3000/mcp",
    leeway=30,
    options={"require": ["exp"]},
)
```

All four checks happen in PyJWT's `jwt.decode`. An authorization server that writes its own identifier into `aud` calls for a different `audience`, and one using another algorithm must publish keys with an `alg` value.